**Lenient Mode and Strict Mode compared**

The rubric file of the Prior Authorization Review Skill (`references/rubric.md` in Anthropic's anthropics/healthcare repository) describes two policies for recommending outcomes on prior authorization requests. Lenient Mode is the default. Strict Mode is an optional customization for organizations that prefer to deny certain requests automatically rather than pend them. The table sets them side by side for the problems where the difference matters.

| Problem found | Lenient Mode | Strict Mode |
|---|---|---|
| Provider NPI not verified | PENDING; ask for provider credentialing documentation | DENY |
| CPT/HCPCS codes invalid | PENDING; ask for code clarification or a corrected submission | DENY |
| ICD-10 codes invalid | PENDING; ask for diagnosis code clarification | DENY |
| Required criteria NOT_MET | PENDING; ask for additional clinical documentation | DENY |
| Required criteria INSUFFICIENT | PENDING; ask for the specific missing documentation | PENDING |

In Lenient Mode each of these problems turns into a request back for something concrete: credentials, corrected or clarified codes, or clinical records. Strict Mode converts three categories into denials, namely an unverified provider, any invalid codes, and required criteria rated NOT_MET. The INSUFFICIENT rating keeps its PENDING outcome, as the rubric's Strict Mode wording makes explicit: "If required criteria NOT_MET → DENY (only use PENDING for INSUFFICIENT)".

Moving from the first policy to the second is done by editing the rubric. The organization changes PENDING to DENY in the decision table's Action column for those three categories, and then updates Step 3 of "How to Apply These Rules" so that it matches. The skill's recommendations are drafts that need human review before becoming final.